The beta `access_transparency` field of the Claude API's Compliance Settings, which reports whether Access Transparency is on, behaves differently on reads and updates when the status can't be read. Getting Compliance Settings returns an error in that case. An update still saves, but it then reports `disabled` whatever the real status is. To check the true value after such an update, call `GET /v1/organizations/compliance_settings` again, sending `anthropic-beta: efs-2026-10-01` so that the field is returned.